**`ClaudeAgentOptions` for all skills (Python)**

`ClaudeAgentOptions` in the Python Claude Agent SDK can enable every discovered Agent Skill and pre-approve tools that skills commonly need. Because `cwd` is the current working directory, run this inside a project with `.claude/skills/` in that directory or any parent up to the repository root.

```python
import asyncio
import os

from claude_agent_sdk import query, ClaudeAgentOptions


async def main():
    options = ClaudeAgentOptions(
        cwd=os.getcwd(),
        setting_sources=["user", "project"],
        skills="all",
        allowed_tools=["Read", "Write", "Bash"],
    )

    async for message in query(
        prompt="Help me process this PDF document", options=options
    ):
        print(message)


asyncio.run(main())
```